`max_tokens`, `server_timeout_minutes` and a server tool's `max_uses` are all per-request limits. With Resumable Messages, a beta feature of the Claude API, one turn can consist of several requests, so none of the three caps the turn as a whole. Code that resumes every pause has to total `usage` itself and stop at its own limit for the turn.